The Excel Output Spec of the tabular-review skill, in the corporate-legal plugin of anthropics/claude-for-legal, adds one requirement for CSV output. Besides prefixing text from documents, tool results or user pastes with a single quote to stop formula injection, Claude must escape embedded commas, double quotes and newlines. The spec names RFC 4180 quoting as the method for this escaping.